The setup page's tool call test divides a certificate option change on a Claude Enterprise MCP tunnel into two phases. In the first phase you add the second install, which uses the new option. The next phase, moving added hosts and removing the first install, starts only when the second install passes that test. Early removal of the first install, under its three conditions, is the exception and happens before the second install is set up.